**First draft of my rubric is done, built from my boss's gripes about our Claude research tool. What cleanup pass does it need?**

Go through it three ways. First, lift each complaint to the principle behind it: "it shouldn't cite Wikipedia" becomes "cites credible sources", with no single domain hard-coded. Second, compare the criteria with each other and confirm that no two score the same underlying quality, which would count it twice. Third, find any criterion that asserts a checkable fact, such as "the API returns field X", and verify it against docs or code before it goes in. Rubrics are as prone to hallucination as any other generated text, so a factual line can simply be wrong.